**Q: Released Claude Fable 5.1, no second model, default settings: what's the repo-task score?**

It scored 85.7%, solving 317 of 370 tasks on Anthropic's internal agentic-coding benchmark, where each repository task is graded by the repository's own tests. The run took place on October 7, 2026, with Claude Fable 5.1 working alone at `high`, which is its default effort level (effort is the setting that trades cost for intelligence). It used one attempt per task. Keep that in mind when comparing it with Claude Opus 5.5 alone, whose 86.6% at `medium` and 88.4% at `high` on the same benchmark each came from five attempts per task in September 2026.